**What gets reused when you pick a conversation back up**

Unchanged content and an unexpired cache entry are the two things that decide how much is reused when you return to an earlier Claude Code conversation. Any opening portion of the request that still matches exactly, and whose cache lifetime has not run out, is read from the prompt cache. This rule governs the first request after you resume a session.